A developer setting up Claude Code for his firm's accounting team wants to know how an address export reaches TRES Finance and what happens before any data is pulled. In the TRES Finance plugin, the `tres-export-3rd-party-contacts` skill sends every GraphQL call through one MCP server, named user-tres-finance, using that server's `execute` tool. The workflow opens with an authentication step. The skill tells Claude to call `get_viewer`, passing no arguments, for two purposes: to confirm that the session is active and to note the name of the organization. That name is used again at the end, where the suggested filename follows the pattern `tres_3rd_party_contacts_<org_name>_<date>.xlsx`. Fetching the unidentified addresses comes only after this first call, as step two.